An organization-owned Plugin in a Claude Enterprise organization stops inheriting its marketplace's default installation setting once an organization-wide value is written for it. Sending a value that matches the default is no exception: if the marketplace default is `available` and an administrator writes `available`, inheritance still ends. The request that has this effect is a call to the Claude Plugins API's Set Plugin Installation Setting endpoint with the literal `organization` as the `target` path parameter.